The author of a text adventure game drops the earliest chapters from the history once a campaign grows long, and keeps the latest scenes. She needs the story to continue on Claude Fable 5.1 without errors after each cut.

Claude Fable 5.1 has preserved thinking, so the Claude API applies a prefix check: thinking fails it when the messages it followed have changed or disappeared. After her code cuts or summarizes older turns, the thinking in the kept scenes is in exactly that state.

She can take either of two routes. One is to remove the thinking from the turns she keeps before sending the next request. The other is to send `"drop_block"`, an option that relies on the `thinking.block_binding` setting and the `thinking-binding-controls-2026-08-01` beta in the `anthropic-beta` header. Losing that thinking does not hide the scene: Claude still reads a kept turn without it.